**Does prompt caching mean I upload less?**

*I figured that once my conversation is cached, the Claude API has it and my requests get smaller. But they keep growing every turn.*

Prompt caching doesn't shrink the request. It spares the model from re-reading the prefix, the earlier content that matches a previous call. Every call still uploads the whole conversation, and the API handles all of it again before the model starts. That work remains part of the wait your client sees for the first token, even with good cache hits.

Sending less is the job of a different feature, message threads, where each call after a conversation's first carries only its new messages. A thread caches nothing, so evaluate it on top of caching rather than as a replacement.